Architects at a small design firm have an internal agent that drafts project briefs, and its settings screen lists the stronger models that can guide it. The developer wants a label beside each one saying whether its guidance can be displayed.

The agent relies on the advisor tool (Messages API, beta header `advisor-tool-2026-03-01`), where an executor model consults an advisor model. Five advisor models return plaintext advice, as an `advisor_result` with a `text` field:

- Claude Opus 4.8
- Claude Opus 4.7
- Claude Opus 4.6
- Claude Sonnet 5
- Claude Sonnet 4.6

Every other advisor model, `claude-opus-5-6` for example, returns an `advisor_redacted_result` whose `encrypted_content` the executor can use but the application can't read. The label can therefore be "readable" for those five and "encrypted" for the rest. The screen should also list only advisors that form a valid pair with the chosen executor.